**Q: If I export my Claude data, do I get full backups of my artifacts, with version history and comments?**

No. A Claude data export gives you a list of artifacts with a link to each, not their contents. Entries can also carry details like title, description, type, dates, view counts, and the number of people each artifact is shared with. The artifacts' text, files, comments, and earlier versions are excluded, as are files uploaded to artifacts. Saved data is in transition: Anthropic is removing artifacts' saved data from exports, and yours may still contain it until that change reaches you.